**How to save a launch design process as a skill in Claude**

Suppose a marketer has built launch graphics in Claude from brand guidelines, a customer story and approved product lines, then followed up with corrections until the design met their standards. That process can be kept. A skill is a set of steps written down for Claude, and saving one lets Claude apply the same steps to the next launch design.

1. **Stay in the chat where the design was made.** Claude can turn that conversation into a repeatable skill, so make the request there. A message like this one works:

   > Turn the process we followed for this design into a skill called launch-design-process. For any launch I name, it should lay out the artboards I ask for to our brand guidelines, and use the approved quotes, numbers, and product lines word for word. It should cite where each one came from, apply the corrections I gave you in this chat, and list any wording that is its own.

2. **Save the skill** when Claude finishes writing it.

3. **Run one test.** Open a new chat in the brand project, the Claude project that holds your brand files and instructions. Name the launch you just designed, type `/launch-design-process`, and compare the new design with the original.

4. **Use it on the next launch.** Start another new chat in the same project, name the new launch, and type `/launch-design-process`. Claude can apply the saved process to that launch.

The name `launch-design-process` is an example. If you choose another one, type `/` followed by that name.